**How to finish your own move to Claude Enterprise in Claude Desktop**

After your organization switches Claude Desktop from a cloud provider to Claude Enterprise and you sign in on your usual computer, several items still need a step from you.

1. **Add your instructions.** Open **Settings > Privacy > Import** and choose **Add instructions**. This brings over personal instructions your account doesn't have yet.
2. **Add your memory.** Once the memory settings are on for your organization, choose **Add to memory** on the same screen. Claude saves what's useful to your memory, phrased in its own words.
3. **Recover Code sessions from untrusted folders.** Sessions in folders that Claude Code on this computer trusts have migrated already. For the others on this computer, trust the folder, then add the sessions in **Settings > Privacy > Import**.
4. **Re-enter sensitive extension settings.** Values such as API keys aren't carried over. If you had typed one, Claude installs the desktop extension, keeps it off, and notifies you. Type the value in **Settings > Desktop app > Extensions**, then turn the extension on. Set each extension's tool on/off switches again too, since they don't migrate.
5. **Install plugins.** Marketplaces you added over HTTPS from github.com, gitlab.com, bitbucket.org, or a GitHub Enterprise host your organization connected to Claude migrate after your administrator turns on the skills settings, as long as Claude can access the repository. Install what you want from **Plugins** or **Customize > Plugins**, whichever your sidebar shows.
6. **Set up the rest again.** Remote connectors, other plugin marketplaces, and plugins you didn't upload yourself are not migrated.